Coverage is the part of the Claude Security plugin's report, `CLAUDE-SECURITY-RESULTS.md`, that states what a scan examined and what it did not. It names every area deliberately left out and why, drawing on `coverage.skippedComponents`, whose entries carry the omitted paths and a one-line reason such as vendored, generated or documentation. The plugin's report spec says "a directory skipped on purpose is disclosure, not failure," and holds that Coverage makes the rest of the report trustworthy.